A bootcamp student learning Zoom integrations finds two kinds of material in the same Claude plugin: a table of API calls and a folder of examples. Which one should he copy a URL path from?

The Zoom plugin in Anthropic's knowledge-work-plugins repository answers this in its AI Companion API reference, `ai-companion.md`, part of the rest-api skill. That file is meant for endpoint discovery and inventory, meaning finding out which endpoints exist and what their paths are. The skill's `../examples/` folder has a different job: the reference says to use it "for orchestration patterns, not as the canonical source of path names."

The reference's methods and paths are generated from the official Zoom API Hub `paths` object. The student takes `/aic/users/{userId}/conversation_archive` from the reference table and reads the examples for how calls are arranged into a working flow.